# Code review: a first call to the Claude for Government Analytics API

The submitted curl command is meant to fetch token usage by model:

```bash
curl -H "Authorization: Bearer <your-admin-api-key>" \
  "https://<claude-for-government-host>/gateway-api/v1/organizations/analytics/usage?starting_at=2026-10-01T00:00:00+02:00&group_by=model"
```

**Authentication header.** The Analytics API doesn't read a key sent as `Authorization: Bearer`, and the result is 401 `x-api-key header is required`. Put the key in `x-api-key`. With a client or SDK that sends only Bearer, set that header by hand.

**Beta header.** It's missing. While the API is in beta, a request without `anthropic-beta` gets 400 `beta_header_required`.

**Parameter name.** The parameter is `group_by[]`. A 400 `Extra inputs are not permitted` is the cue to check a parameter's name, brackets included. Add `--globoff` so that curl leaves `[]` alone.

**Timestamp.** In a hand-built URL, a `+` in an offset has to be written `%2B`. If the API responds 400 `must be an RFC 3339 timestamp with a UTC offset`, use the form `2026-10-01T00:00:00Z`.

Revised:

```bash
curl --globoff \
  -H "x-api-key: <your-admin-api-key>" \
  -H "anthropic-beta: analytics-usage-cost-2026-08-24" \
  "https://<claude-for-government-host>/gateway-api/v1/organizations/analytics/usage?starting_at=2026-10-01T00:00:00Z&group_by[]=model"
```

**Errors that may remain.**

- 400 `The analytics API is not enabled for this organization.` The API is off by default; turn on the **Analytics API** setting.
- 401 `invalid or revoked admin API key`. Check the key or create another. Keys are revoked when their organization is deactivated.
- 403 `missing_scope` for `read:analytics`. Use a key from the organization's **Admin API keys** page, created with **Usage and cost reports**.
- `missing_scope` for `read:compliance_activities`, or `no such Compliance API endpoint` (403 or 404). The call reached the Compliance API's address. Correct the address, because a new key changes nothing.